**Our team is choosing a runtime for a Claude-powered app, and a colleague says React Native is fine because "it's all JavaScript." Is that right for the Anthropic TypeScript SDK?**

No. React Native is not supported by the Anthropic TypeScript SDK (`@anthropic-ai/sdk`) at this time. The supported runtimes include:

- Node.js 20 LTS or later, limited to versions that haven't reached end of life (non-EOL)
- Deno v1.28.0 or higher
- Bun 1.0 or later
- Cloudflare Workers
- Vercel Edge Runtime
- Nitro v2.6 or greater
- Jest 28 or greater with the `"node"` environment

Check your test setup as well, since Jest's `"jsdom"` environment is also unsupported at this time. Web browsers are disabled by default to avoid exposing your API credentials. To ask for another runtime, open or upvote an issue on the SDK's GitHub repository.